An outdoor-events planner hired Rafael to let Claude look up weather on request. His Kotlin project builds, and now he needs an object that identifies his program and announces that it offers functions the model can call. In the Model Context Protocol (MCP), such functions are tools, which the LLM calls with user approval.

With the MCP Kotlin SDK, Rafael creates a `Server`, as the weather tutorial does:

```kotlin
val server = Server(
    Implementation(
        name = "weather",
        version = "1.0.0",
    ),
    ServerOptions(
        capabilities = ServerCapabilities(tools = ServerCapabilities.Tools(listChanged = true)),
    ),
)

// register tools on server here
```

`Implementation` carries the server's name and version. `ServerOptions` carries the capabilities, here tools with `listChanged = true`. In the tutorial's `runMcpServer()` function, tools are registered on the server right after this, before the transport is created.